**Could someone give me a copy-paste way to log each time I interrupt Claude in Claude Code?**

Add an `Interrupt` hook to `.claude/settings.json`. This one uses jq and needs Claude Code v2.1.335 or later:

```json
{
  "hooks": {
    "Interrupt": [
      {
        "matcher": "user",
        "hooks": [
          { "type": "command", "command": "jq -c '{source, reason}' >> ~/claude-interrupts.log" }
        ]
      }
    ]
  }
}
```

Try it out by pressing `Esc` while Claude is in the middle of a response. The line `{"source":"user","reason":"stop"}` gets appended to `~/claude-interrupts.log`. The `user` matcher restricts logging to interrupts with that source, and deleting `matcher` logs the other sources too. Interrupting with `Ctrl+Enter` to send queued messages won't trigger the hook, and it doesn't run while Claude Code is exiting.